An ERP administrator knows that his item records hold several money fields, and one of them simply mirrors what the customer pays. He asks which one Claude would treat as cost. The quote-build skill in the Claude for Manufacturing plugin does not leave this open. Standard cost and the item master come from the ERP, either NetSuite or Infor M3, and each cost is read from the field that the plant profile's cost map names. A field equal to the sell price is never treated as a cost.

Infor M3 needs separate handling because, according to the skill, it gives no standard cost. For that system the skill uses last purchase price first, following the plugin's shared file `erp-connectors.md`. The administrator should therefore check that the cost map in the plant profile names the right fields.